`HOST.md` and `host.sh` are the two facilitator files at the top level of Agent Battle, a Claude Managed Agents workshop in the `agent-battle/` directory of Anthropic's `anthropics/cwc-workshops` repository. `HOST.md` is the facilitator runbook, and the workshop README sends anyone hosting a session to it. `host.sh` is the facilitator's script for a self-hosted event server, which the README marks as the fallback path.